**Q: Doesn't writing everything to our own bucket make Enterprise Frontier Safeguards the natural home for HIPAA workloads on Claude?**

No, and owning the storage doesn't change that. Enterprise Frontier Safeguards (EFS), which is in beta, does write its Sealed Safety Data to storage that you own, but it is not a HIPAA-eligible service. A Business Associate Agreement (BAA) that you hold with Anthropic doesn't extend to EFS either.

The rule that follows is strict: keep protected health information (PHI) out of every workspace that uses EFS. A workload that contains PHI has to run somewhere other than an EFS workspace.